Four messages in a row can come back blocked although only the first one broke policy. The cause is that the full conversation travels with every request, so the rejected text or file is resubmitted alongside each follow-up. An AI security server that judges the transcript as a whole sees the same material again and returns another deny. Work resumes after the user takes that content, plus any file Claude would reread, out of what the app sends next. This is how denials behave under Inference hooks, the inline allow-or-deny check for Claude Enterprise organizations.